Three variants per scope is the usual arrangement for Zoom Users endpoints, though not a universal one, in the granular OAuth scopes reference bundled with the Zoom plugin for Claude in anthropics/knowledge-work-plugins. A scope appears with no suffix, with `:admin` and with `:master`. Deleting a user follows this with `user:delete:user` and updating one with `user:update:user`. Reading a user shows the full set, `user:read:user`, `user:read:user:admin` and `user:read:user:master`, under the endpoint "Get a user".